Devika's agency resells Claude access to a dozen client companies. To record which client a call was made for, her team pastes the client's name into the prompt text, and she wants a proper way to say it in the request itself.

The Claude API offers user profiles for this. A user profile is a record of an entity that a platform serves through the API, such as an end-user of its product or a company to which it resells Claude access. Each profile has an `id` beginning with `uprof_`. Sending that `id` in the `anthropic-user-profile-id` header attributes the request to that entity:

```
anthropic-user-profile-id: uprof_011CZkZCu8hGbp5mYRQgUmz9
```

Three kinds of request can carry the header: Messages, Message Batches and token counting. Devika's live calls, her batch jobs and her token counts can therefore all be attributed to the right client.